To keep spending down, the developer of a tractor dealer's service assistant trims the long maintenance manual before each Claude call, cutting different chapters depending on the question. The trimming code is fragile, and every request now opens with different text.

Prompt caching in the Claude API suits large context that is sent repeatedly, and it can reduce costs by up to 90%. The condition is that the prefix, the opening stretch of the request, stays identical. Caching is a prefix match, so a change to any byte in the prefix invalidates everything after it. Varying excerpts work against that match, while one unchanged manual in the system prompt supports it. With the Python SDK:

```python
response = client.messages.create(
    model="claude-opus-5-6",
    max_tokens=16000,
    cache_control={"type": "ephemeral"},
    system=full_manual,  # byte-for-byte the same on each call
    messages=[{"role": "user", "content": "When is the hydraulic filter due?"}],
)
```